The skill-creator plugin, in Anthropic's anthropics/claude-plugins-official repository on GitHub, has a README that names four situations for using it. The first is a user who wants to create a skill from scratch, and the second is one who wants to update or optimize an existing skill. The remaining two concern measurement: running evals to test a skill, and benchmarking skill performance with variance analysis.